# Troubleshooting: Claude Sonnet 5.5 does too little or too much

## The coding agent stops before finishing

At `low` and `medium` effort (the setting for how much the model thinks), Claude Sonnet 5.5 sometimes checks in early on agentic coding tasks. It may ask you to confirm a plan, raise a question it could resolve alone, or complete one part of a multipart task and ask whether to continue. Try higher effort first. If the level must stay, add both paragraphs to the system prompt:

```text
Keep working until everything the user asked for is done, and only stop to ask when you can't go on without the user or before a risky step.

When the work the user asked for is done and checked, stop and report. Don't add features, tests, files, docs, or refactors that weren't asked for. If you think one would help, mention it at the end instead of doing it.
```

Expect longer, costlier sessions at those two levels, since more work gets done. Leave your own rules on risky or irreversible actions in place, because this text doesn't replace them.

## The diff contains files nobody requested

Claude Sonnet 5.5 tends to add tests, documentation, and small supporting files that follow your repository's conventions. This happens at all effort levels and increases with effort, while the requested change stays close to the request. To restrict changes to what was explicitly asked, use only the second paragraph above. At `xhigh` and `max`, it reduces the extras and shrinks changes overall.

## It built something when you wanted ideas

An open-ended request like "show me what you can do with this" can lead Claude Sonnet 5.5 to start a presentation, report, or video. State in the request that you want ideas or a plan first, or add:

```text
When the user asks for ideas, options, or a plan, give them that and stop. Don't start building or changing anything until they say to go ahead.
```